A fix has told the platform engineer at a car rental company to rerun setup for the Claude Enterprise MCP tunnel behind its fleet assistant. The tunnel is managed by Argo CD, so he needs the steps for that tool.

On Argo CD, running MCP tunnel setup again starts with this setting:

```yaml
setup.skip: false
```

He then starts a full sync. If he is retrying after a failed sync, he starts it the way the fix for an Argo CD sync that fails at setup describes. When the tunnel uses the company's own certificate authority (CA), there is a third step: he sets `setup.skip` back to `true` afterward.

He keeps the `mcp-tunnel` Secret during all of this, because it can hold a CA already on the tunnel, which setup keeps. With his own server certificate as the certificate option, setup doesn't run.